**The Claude Code plugin system and its commands**

The plugin system was released in Claude Code 2.0.12 on October 9, 2025. It extended Claude Code with custom commands, agents, hooks and MCP servers obtained from marketplaces. These commands came with it:

```
/plugin install
/plugin enable/disable
/plugin marketplace
/plugin validate
```

The first three manage plugins, while `/plugin validate` checks a plugin's structure and configuration. For team collaboration, the release offered repository-level plugin configuration through `extraKnownMarketplaces`.